**No error from `$.theme.set`, yet some messages ignore my colors. Bug?**

Check contrast first. When a Claude Code mod styles messages in the Desktop app's Code tab and the text has less than 3:1 contrast with its background, the affected message, heading, or tool row shows in the app's own colors. `$.theme.set` reports no error in this case, so a `try`/`catch` around the call has nothing to log.

The fix is to choose a text color and a background color that are further apart. Look at the result in both light mode and dark mode. Message styles require Claude Code v2.1.329 or later in the Code tab, and the terminal, the VS Code extension, and the mobile app show messages without them.